One Google Cloud invoice, with Claude usage counted against a commitment the customer already has with Google Cloud: that is the billing arrangement Anthropic described on October 22, 2026 for its managed route to the Claude Platform on Google Cloud. A customer with an existing Google Cloud commitment sees it drawn down by the Claude usage that runs through Claude Models on Google Cloud (Anthropic managed).